Deep mode, in the math-olympiad skill from anthropics/claude-plugins-official, is a single focused agent that works with unlimited time and no wall-clock pressure. It may run targeted computation: modular arithmetic checks, small-case enumeration and symbolic verification of identities. Exploratory brute force and unbounded recursion are ruled out. The agent begins from the reason the earlier tight-budget run abstained. If verifiers found a specific gap, it starts at that gap; if the solvers never claimed a complete proof, it starts from what they partially proved.